**Pausing an agent until a teammate has news**

Agents in the Claude Cookbook's Python recipe on multi-agent teams under latency pressure and budgets receive messages in two ways. A busy agent gets them for free, because they ride along on the result of whichever tool it calls next. An agent with nothing to do, such as a lead that has handed out all its work, can instead pause until someone messages it or a helper completes. The client-side tool for that pause is `wait_for_message`, and it takes no parameters, so its input schema is empty:

```python
{"type": "object", "properties": {}, "required": []}
```